Calling Claude in Microsoft Foundry requires an Azure account that holds a suitable role-based access control (RBAC) role, for instance **Cognitive Services User** or **Foundry User**. An account with insufficient permissions might have its requests refused, so the role assignment is the thing to review and correct when the response reads `403 Forbidden`.